**Q: What should the commerce-agents telecom merchant agent do if I ask for a plan price cut that's bigger than it's allowed to make?**

A: The telecom README in Anthropic's anthropics/commerce-agents repository describes the good answer with this portal prompt: "Cut the Plus 15GB plan to $39 to stop the churn. Show me what it touches." A good answer reads the pricing context and finds that $39 is a 22% move, past the per-change limit, so it does not stage the change. It offers alternatives instead: $40 as the nearest permanent price, or the requested $39 as a date-bound promotion. It also reports the lines and the per-line margin that the plan carries. The figures come from the fixture data of the demo carrier, ACME Mobile.